Kwame, an engineering manager at a travel booking company, restricted model choice through Claude Code managed settings. Later he discovered a developer's script calling the API directly with a model that he thought he had ruled out, and he filed it as a policy bug.

Nothing malfunctioned. Managed settings are the settings an organization deploys to every developer's machine for Claude Code, and they bind Claude Code only. A developer who calls the API from another tool isn't under them. Keys such as `deniedModels`, `availableModels` or `permissions.deny` govern Claude Code sessions, and the script never launched Claude Code.

An application that does launch Claude Code, such as Claude Desktop, an IDE extension or an Agent SDK app, is a different case because Claude Code is running there. Kwame should describe his policy as covering Claude Code, not all API use.